Repricing repeated input is how prompt caching lowers a Claude API bill, so an estimate has to isolate the input that truly repeats. Content qualifies when multiple requests share it and its bytes do not change. The estimator takes current spend on that content and recomputes it at the cache-read rate, using the Pricing page entry for the model that serves the workload, because the discount fraction varies from model to model. The outcome is the caching ceiling.